**Worked example: the plain-Python ends of a Claude summarization pipeline**

A long-document pipeline in the style of the Claude Cookbook summarization guide has ordinary Python on both sides of the model calls. Text is sliced before it goes to Claude, and tagged output is parsed after it comes back. Both ends can be traced by hand.

**Slicing.** `summarize_long_document(text, max_tokens=8192)` opens by calling this function:

```python
def chunk_text(text, chunk_size=2000):
    return [text[i : i + chunk_size] for i in range(0, len(text), chunk_size)]
```

Suppose the text has 5,000 characters. With the default size, `range(0, 5000, 2000)` yields 0, 2000 and 4000, giving slices of 2,000, 2,000 and 1,000 characters. Claude summarizes the three separately, and a final call merges the results into a meta-summary, meaning one summary built from the chunk summaries.

**Parsing.** Assume the final text includes this section:

```
<parties involved>
- Sublessor: Cohen Brothers, LLC (d/b/a Cohen & Company)
- Sublessee: Taberna Capital Management, LLC
</parties involved>
```

The guide's `parse_sections_regex` runs `re.findall(r"<(.*?)>(.*?)</\1>", text, re.DOTALL)`, which returns the tag name and the content between the tags. It splits the content on newlines, skips blank lines, applies `item.strip("- ").strip()` to the rest, and stores the list under the tag name:

```python
{"parties involved": [
    "Sublessor: Cohen Brothers, LLC (d/b/a Cohen & Company)",
    "Sublessee: Taberna Capital Management, LLC",
]}
```

**Checking.** Before using the data, the example code tests it:

```python
if isinstance(parsed_sections, dict) and "parties involved" in parsed_sections:
```

Here the test passes, so the code prints "Parties involved:" followed by the two items. Had the tag been missing, the `else` branch would print "Error: Parsing failed or 'parties involved' section not found." and then the parsed result.